Two freelancers sharing an office each fixed nearly the same broken test for their clients, yet one of them used far more tokens doing it. They want to know how identical work came out at different prices.

Lydia Hallie's August 14, 2026 article on Claude Code sessions explains it. Until recently, she writes, coding tools were a flat fee or free: an editor cost the same whether you fixed one test or fifty. With agentic coding tools like Claude Code, each task has its own price.

In the cheap session, Claude reads the test and the file it covers, edits, and finishes in a handful of turns. In the expensive one, it greps the repo and reads a dozen files on the way to the same two, and every turn carries along everything read earlier. That session spends more tokens, and the model also has to think about ten files it didn't need.